A language-practice app holds long conversations with learners and streams Claude's replies in its mobile view, while its email digest uses no streaming. The developer has turned on server-side fallback, in which the `fallbacks` request field lets another model take over a refused request. Now he needs to parse the result and continue the conversation correctly.

Claude Platform defines this in the "Server-side fallback responses" page. It describes what a response holds after a fallback, both with streaming and without it, so it covers the mobile view and the digest. The page also specifies what to send back on the next turn. He uses the streaming and non-streaming descriptions for his two parsers, and the next-turn guidance for the code that builds the learner's following request.